# Comparison: Zoom RTMS Bot and Zoom Meeting SDK Bot

The Zoom plugin, a partner-built plugin in Anthropic's knowledge-work-plugins GitHub repository, compares two ways to build a Zoom meeting bot. An RTMS bot uses Real-Time Media Streams, subscribing to meeting media over WebSockets. A Meeting SDK bot runs the full SDK and joins the meeting as a participant.

| Aspect | RTMS bot | Meeting SDK bot |
|---|---|---|
| Visibility | Invisible, read-only service | Visible participant |
| Interaction | Cannot interact | Can send chat and reactions |
| Recording control | None | Full (local, cloud, raw) |
| Authentication | REST API trigger + webhook | JWT + OBF token |
| Join dependency | None on participants | Owner must be present |
| Retry logic | Not applicable (webhook-based) | Required (owner presence) |
| Media access | Audio, video, text, share, chat via WebSocket | Raw audio, video, share via SDK |
| Resource usage | Lower (WebSocket only) | Higher (full SDK) |

Several rows explain one another. The join dependency accounts for the retry row: a Meeting SDK bot needs the owner in the meeting, so it must have retry logic, whereas an RTMS bot is driven by a webhook and waits on no participant. Read-only status likewise accounts for the RTMS bot's lack of recording control.

The right-hand column costs more resources, and the plugin names the cases that call for it. It points to a Meeting SDK bot for interactive bots, recording and moderation. Its specific conditions are a need to interact with the meeting through chat or reactions, a need for local recording control, a wish to be visible in the participant list, or the processing of your own meetings.